**Q: If I point Cowork at a folder on my machine, where do the outputs end up? And does each task need its own folder?**

When Claude Cowork works in a folder on your computer, it reads what is there and saves new files alongside the existing contents. Working in a local folder is done in the Claude desktop app, where you choose the folder by selecting **Work in a folder** in the chat bar. A separate folder per task is optional. You can scope the folder to a single piece of work, or point Cowork at a broader directory that several tasks share.